A two-person startup wants its calendar connector listed so that Claude users can find it. Before submitting, the founder asks what would make the server fail review outright.

The tool-design reference in the `build-mcp-server` skill (from the `mcp-server-dev` plugin in anthropics/claude-plugins-official) lists pass/fail review criteria for any MCP server that will be submitted to the Anthropic Directory. Two of them concern each tool's metadata. Every tool must include the `readOnlyHint`, `destructiveHint` and `title` annotations, because these determine auto-permissions in Claude. Tool names must also be 64 characters or fewer.

The founder goes through the tools one at a time, adds any of the three annotations that are missing, and shortens any name over the limit. The full list of criteria is at https://claude.com/docs/connectors/building/review-criteria.